Letting end customers type requests in their own words does not automatically make a Claude-based offering promptable. What comes back also matters. If a traveler writes a free-form description of a trip and can receive nothing except hotels or flights drawn from the developer's inventory, the output is limited. Claude Platform gives this product, travel search, as an example of the non-promptable class among its two offering classifications.